Fatima inherited a repository whose CLAUDE.md, the instruction file that Claude Code loads, was written long ago. One line describes a folder layout that no longer exists. Another tells Claude to refactor only one file at a time, and nobody remembers why it is there.

Two habits keep Claude Code instruction files current. The first is to review CLAUDE.md edits in pull requests like any other documentation change, so that the conventions track the code. That practice is aimed at problems like the stale folder description.

The second is to revisit the files after major model releases. An instruction that worked around an older model's limitation may become overhead once a newer model handles the case on its own. Fatima's single-file refactor rule is an example, and it can be deleted once the limitation it addressed is gone.